Two Claude backends power a network-monitoring product: the Claude API and Claude Models on Google Cloud (Google managed). One customer's organization is approved for an Anthropic program and has linked its user profile, the record that lets Anthropic tell that customer's traffic apart from everyone else's. Every request carries the profile's ID, yet the program has no effect on the Google Cloud requests.

The likely gap is the Google Cloud project itself. Anthropic can match user profile IDs to a platform's user profiles on Claude Models on Google Cloud (Google managed) or Amazon Bedrock only when the sending project or AWS account is linked to the platform's Anthropic organization. Without that link, programs that apply to a user profile don't take effect on those requests. The vendor should link the project to the organization that creates its user profiles, knowing it can't unlink the project itself and that linking can change the project's access.